**I'm new to the Anthropic Terraform provider. When I read Claude Tag Bundles with it, what information do I get back about each one?**

The `anthropic_beta_claude_tag_bundles` data source returns a list named `items`, and every entry in it has six attributes. All six are read-only, and all six have the type String.

Three of them identify or describe the Bundle: `id` is its identifier, `display_name` is its name, and `description` says what it is for. A fourth, `instructions`, holds the Bundle's instructions for Claude. The remaining two record times: `created_at` is the time the Bundle was created, and `updated_at` is the time of the last change to the Bundle. The provider is in public beta, and breaking changes may require configuration updates.